# Worked example: paging through 45 results

Tools that list resources should paginate, meaning that they return results one slice at a time. The Python MCP (Model Context Protocol) server guide in Anthropic's mcp-builder skill, part of the anthropics/skills repository, shows this pattern:

```python
class ListInput(BaseModel):
    limit: Optional[int] = Field(default=20, description="Maximum results to return", ge=1, le=100)
    offset: Optional[int] = Field(default=0, description="Number of results to skip for pagination", ge=0)

async def list_items(params: ListInput) -> str:
    data = await api_request(limit=params.limit, offset=params.offset)
    response = {
        "total": data["total"],
        "count": len(data["items"]),
        "offset": params.offset,
        "items": data["items"],
        "has_more": data["total"] > params.offset + len(data["items"]),
        "next_offset": params.offset + len(data["items"]) if data["total"] > params.offset + len(data["items"]) else None
    }
    return json.dumps(response, indent=2)
```

`limit` caps the slice size, accepts 1 through 100 and defaults to 20. `offset` counts the results to skip, starts at 0 and cannot be negative.

Suppose the API holds 45 items and the caller keeps the default limit.

1. The first call uses offset 0 and receives 20 items. Because 45 > 0 + 20, `has_more` is true and `next_offset` is 20.
2. The second call uses offset 20 and receives 20 more. Because 45 > 40, `has_more` stays true and `next_offset` becomes 40.
3. The third call uses offset 40 and receives the last 5. Since 45 > 45 is false, `has_more` is false and `next_offset` is `None`.

All three responses carry the same six keys. That matches the guide's rules for JSON output, which ask for consistent field names and types in complete, structured data that includes every available field and its metadata.

The guide's sample tool docstring shows how such a contract is documented. Its Args section gives each input's type along with example values, range and default where these apply. Its Returns section writes out the success schema with a type and comment for each field, plus the form of error responses.